**Q:** Our per-user OpenSSH client won't connect in Claude Desktop on Windows, so I told the user to run the app as administrator. That usually clears up permission problems, doesn't it?

**A:** Here it does the opposite. An OpenSSH client under the user's `AppData\Local` folder, named in `sshClientPath` with Claude Desktop 4.4212.0 or later, makes the connection for SSH remote sessions only when Claude Desktop runs without administrator rights. The app has those rights in these cases:

* It is started as administrator.
* It runs under the built-in Administrator account.
* The user is an administrator on a device with User Account Control turned off.

A service, a scheduled task, or an SSH session that starts the app can give it those rights too. With them, connections fail with the card "Ask your IT team to fix the configured SSH program".